A musician promoting a tour has explicitly asked for a more cinematic feel in a video joined from several generated clips. He wonders whether that feel comes from movement inside each clip or from something else.

It comes from the cut, according to the QuickDesign skill's first-frame reference in the anthropics/claude-plugins-community repository. When consecutive Seedance segments are concatenated, meaning joined end to end, the viewer's eye snaps to frame 1 of the next segment. If that frame has meaningfully different framing, for example medium to close-up, the cut reads as cinematography. The 4-15 seconds of micro-movement within a segment is decoration and does not define the cut. The musician gets his effect by opening one segment on a medium shot and the next on a close-up. The skill changes framing between segments only on an explicit request like his; by default, segments share one framing.